The discover-brand skill of the Brand Voice plugin opens with an orientation step before any search begins. It tells Claude to explain four stages to the user: Search, Analyze, Generate guidelines and Save. The orientation message also notes that the search usually takes a few minutes, depending on how many platforms are connected. Claude is told to answer any questions about the process first and to wait for the user to confirm before proceeding.